**The session list fails on a shaky connection**

Working from a train, Elias opens an SSH remote session in Claude Desktop and uses `/resume` to find the Claude Code session that he saved on his team's server. He gets `Couldn't load sessions from the host.` and assumes that a company policy has changed.

The message points to something else: either the connection is down, or the host gave no usable answer. His first step is to select **Try again**. If the list loads, nothing more is needed.

If the message returns, it becomes a job for his administrator, who checks the log. Where the host has a launcher, the administrator also checks that the launcher answers correctly and in time. A policy block reads differently: `Your organization's settings don't allow resuming sessions from this host or folder.`